The Android Video SDK overview in the Zoom plugin for Claude sets out a primary implementation path of four steps.

1. The backend generates a short-lived Video SDK token using the Video SDK Key/Secret.
2. The Android app initializes the SDK and joins a session by `sessionName` plus that token.
3. The app binds SDK events to UI state.
4. The app starts and stops media explicitly and cleans up SDK resources on leave.

Only the first step runs on the backend, and the other three take place in the Android app.